Hotel managers chat with a staffing-schedule agent, get their roster, and close the browser tab. Nothing in the product marks the conversation as finished, so hundreds of per-session disks pile up, and an engineer is drafting a nightly script to remove them.

Self-hosted Claude Managed Agents on Kubernetes covers this with a chart value. In `cma-values.yaml`, set `dispatcher.retentionDays`:

```yaml
dispatcher:
  retentionDays: 21
```

The dispatcher, which assigns sandbox pods to sessions, can then delete a session's `/workspace` volume after the sandbox has been stopped for 21 days, even though nobody archived the session. The chart ships with `0`, which turns the behavior off.

The clock doesn't start at zero. Days that a sandbox spent stopped before the change count too, so old volumes can begin disappearing within about 5 minutes after the value is applied.